**The token variable comes up empty**

Farah exports `MY_REGISTRY_TOKEN` in her shell, and her script turns it into an `Authorization` header for a Claude Code plugin download. Run from her terminal, it works. Run by Claude Code from the plugin's marketplace entry, the variable is blank.

Claude Code strips the environment of a `headersHelper` command (v2.1.238 or later) depending on where the command is set. For one in a `marketplace.json` entry, or in a project's `.claude/settings.json` or `.claude/settings.local.json`, every variable whose name looks like a credential is removed, under the same rule used for an MCP `headersHelper`. Both `ANTHROPIC_API_KEY` and `MY_REGISTRY_TOKEN` are removed this way.

Farah changes the script to read its secret from a file or a credential store. Commands set in user settings, a `--settings` file, or managed settings are not subject to this removal.